**Decision guide: may this commercial rate value appear here?**

The `onboarding` skill of the Claude for Manufacturing plugin collects a plant's labor rate, burden rate, margin rules and downtime cost per hour. It treats their sensitivity as a matter of "storage and audience, not secrecy from every consumer." The questions below apply that rule.

*Is the destination an internal working artifact?* The value may be used and displayed. The cost-basis sheet produced by `quote-build` and priced downtime in the morning report are both permitted places.

*Is it customer-facing?* The value never appears. The skill's script tells users so when asking for labor and burden rates: the numbers never go on a customer quote.

*Is it a setup record?* The readable setup summary, the config profile page, the gaps list of missing items, sample data and logs all exclude the values.

*Is it a message in the onboarding conversation?* One place restates the values: the approval-draft section headed "Commercial rates — internal, check these before you say yes". The question asking for the yes, the confirmation after the write and everything else name the rate without its number, as in "labor rate is confirmed in the plant profile".

*Does the plant want the values stored in the plugin at all?* The user is told that the rates are saved in the plant profile and that anyone at the plant who can see the plugin's memory can read that profile. A plant that prefers to keep them out of the profile entirely can have its IT team set them as environment variables.

*Is the pasted item a credential?* None of the above applies to it. A token, password or API key pasted during the commercial rates questions is refused and never repeated, following the plugin's `shared/secret-config.md`.